Jonas follows live scores for a sports site he is building. The provider streams results over a socket, and he would like Claude Code to tell him about each one while he codes. The address he copied from an old script has a username and password written into it, plus a stray space.

Claude Code's Monitor tool can connect straight to a WebSocket feed and report messages as they arrive. To start such a watch, he gives Claude a URL beginning with `ws://` or `wss://`. Three rules govern the URL: ASCII characters only, no embedded credentials, and no whitespace.

His copied address breaks two of them. An address of this shape meets all three:

```
wss://scores.example.com/live
```

Unless a `Monitor` allow rule exists, Claude Code prompts him before Claude connects; in auto mode the classifier decides, unless an ask rule applies.